Out-of-office entries have create, list, edit and delete tools in a Claude integration for Slack and Microsoft Teams users, named `create_out_of_office`, `list_out_of_office`, `edit_out_of_office` and `delete_out_of_office`. The same tool set has `list_team_members` and `get_current_user`. These six are among the 17 tools shown in the Claude marketplace listing for Geekbot, which states that a paid Geekbot plan is needed.